**Q: My team uses Claude Code daily, and I also maintain a script that injects today's date into `system` on each call. Which one should worry me on Claude Fable 5.2?**

Worry about the script. Every Claude Fable 5.2 request gets a prefix check, which catches edits to earlier parts of a conversation. It fails when `system`, `tools` or earlier messages change mid-conversation and thinking blocks are then sent back, and the request receives a 400 error. A script that builds its own Messages API `messages` array and rewrites `system` when the date changes makes that kind of edit.

Claude Code usage needs no change. The same goes for any app whose history is managed by claude.ai, Claude Managed Agents or the Claude Agent SDK.